Chloe wants her agency's Mantle traffic broken out by developer in AWS, just like her regular Amazon Bedrock traffic. She copies the role settings onto the Mantle upstream in `gateway.yaml`, and the Claude apps gateway exits at startup with `Unrecognized key(s) in object: 'assume_role'`.

Her configuration is valid, but her gateway is too old. A `mantle` upstream, which sends inference to Amazon Bedrock's Mantle endpoint, accepts an optional `assume_role` block with the same keys as on a `bedrock` upstream, including `session_name` for per-developer attribution. That requires Claude Code v2.1.318 or later, and earlier gateways exit with that error. After upgrading, this works:

```yaml
upstreams:
  - provider: mantle
    region: us-east-1
    models: [claude-opus-4-7, claude-haiku-4-5]
    auth: {}
    assume_role:
      role_arn: arn:aws:iam::123456789012:role/claude-gateway-bedrock-user
      session_name: email
```

Chloe grants Mantle's IAM actions to that role.